Over the past year, a marketing coordinator built several custom skills in the Claude account she opened with her work email. Now her company is moving such accounts into its organization, and she assumes that picking "bring my stuff" will include them.

It won't. In a Claude Enterprise domain claim, a personal account migrates into the company organization, and the member chooses between bringing conversations and projects or starting fresh. Custom skills don't transfer under either option. Because the original personal account is deactivated in every case, she should export each skill she wants to keep before she migrates, within the 30-day window that starts when the admin initiates the claim.

This limit applies to personal-account migrations. A whole-organization move from Team to Enterprise is different: it retains members' skills, which reappear after an admin re-enables them.